An automation script at a veterinary-clinic software vendor keeps getting refused. It is supposed to tell Anthropic where to forward traces of the appointment assistant's Claude calls, and it authenticates with the Console Admin API key that the team already had.

The key is the problem. The script is creating a telemetry destination, the record that holds an observability platform's OTLP endpoint and how to authenticate with it. On the Claude API platform, a Console Admin API key is always refused for changes to destinations. Swapping in a different API key is unlikely to help, because by default the API refuses other API keys too.

Two kinds of credentials work for adding a destination through the Admin API:

- Sign in to the `ant` CLI as an admin.
- Use an `org:admin` token for a service account that has the admin role.